Registering for a Zoom Events Video On-Demand (VOD) channel uses the singular scope `zoom_events:write:vod_registration`, whereas listing registrations uses the plural `zoom_events:read:vod_registrations`. The registration questions have their own two scopes: `zoom_events:read:vod_registration_questions` to get them and `zoom_events:update:vod_registration_questions` to update them. An `:admin` variant is given beside all four. These OAuth scopes make up the Video On-Demand Registrations table of `granular-scopes.md`, a reference file shipped in the Zoom plugin in Anthropic's knowledge-work-plugins repository.